Priya leads a small mobile team and spends her first half hour each morning scrolling chat threads and open code reviews to find the two things that need her. She wonders whether a ready-made example could do that sorting before she sits down.

Daily brief is built for this job. It is a quickstart in the `managed-agents` folder of Anthropic's GitHub repository anthropics/claude-quickstarts, under `managed-agents/daily-brief/`. Every weekday morning the agent reads the user's Slack channels and GitHub pull requests, works out what that user would act on today, and posts one short brief to a Slack channel. For Priya, the result is a single Slack message to read in place of a tour through many channels and repositories. She supplies a Slack bot token, a read-only GitHub token and a preferences file naming her channels, repositories and destination channel.